Getting or updating a Zoom Phone user's profile settings takes different granular OAuth scopes from getting or updating the profile itself. Six scopes cover the two settings endpoints, three for the read and three for the update, all built on the resource name `user_setting`:

```
phone:read:user_setting
phone:read:user_setting:admin
phone:read:user_setting:master
phone:update:user_setting
phone:update:user_setting:admin
phone:update:user_setting:master
```

This mapping is in the Users table of the Zoom plugin's granular scopes reference, part of Anthropic's knowledge-work-plugins repository.